Raj took courses on anthropic.skilljar.com under his university email but uses Claude with a personal address. He's drafting a message asking support to combine the two histories in Claude Academy. That request can't be fulfilled: the Skilljar import works only when the Skilljar email and the Claude account email match, and history can't be merged across emails. He has two alternatives. He can create a free Claude account with his university email, sign in to Academy with it, and run the import there before the old site closes in early December. Or he can stay on his personal account and pass the course quizzes in Claude Academy to earn the completion badges again.